Span of control, management layers, team sizes and flight risk come under a report called Org Health. Representation by level, team and pipeline belongs to Diversity, while voluntary and involuntary turnover, by team and with trends, is handled by Attrition. A snapshot of the current org by team, location, level and tenure is Headcount. Together these make up the four report types of people-report, a skill in the human-resources plugin of Anthropic's knowledge-work-plugins repository.